Marcus was told to book his Claude Code usage to his team's claude.ai Project and was sent only a link. He isn't sure which part of it to copy.

The value for the `attributionProject` setting is whatever follows `/project/` in the address. When that is a UUID, as in `https://claude.ai/project/4b1d7e2a-9c3f-4e8a-b6d1-2f5a7c9e0b13`, the UUID is the value. Placing it in `~/.claude/settings.json` makes it the default for his own sessions:

```json
{
  "attributionProject": "4b1d7e2a-9c3f-4e8a-b6d1-2f5a7c9e0b13"
}
```

Some Project addresses instead have an ID beginning with `chan_`. In that case he copies the ID and stops at any question mark. This form needs Claude Code v2.1.318 or later, whereas the key itself needs v2.1.305 or later. Reporting by Project also depends on a Claude Enterprise plan and eligibility for Project tags.